**A plugin you never installed appears in Claude Code**

Claude Code can load a plugin that belongs to no marketplace and has no install record. This happens when the plugin is switched on for your claude.ai account, either by you or by your organization. It shows up alongside your marketplace plugins in three kinds of sessions: Cowork, cloud, and terminal sessions signed in with that claude.ai account. You can recognize it by an id ending in `@synced`, in the form `<name>@synced`.